Every time Tomás ships a patch to his SQL-linting plugin for Claude Code, he edits the marketplace entry by hand to bump the number at the end of the npm package name. He would like the entry to describe a whole range of releases.

The `version` field of an `npm` plugin source in `marketplace.json`, the file that defines a Claude Code plugin marketplace, does that. It accepts an exact version, a semver range, or a dist-tag. Claude Code uses it only when `package` is a package name with no version appended, so Tomás has to drop the `@2.0.0` suffix from the name first:

```json
{
  "name": "formatter",
  "source": {
    "source": "npm",
    "package": "@<SCOPE>/<NAME>",
    "version": "^2.0.0"
  }
}
```

If he leaves `version` out altogether and keeps the name bare, Claude Code fetches `latest`.